**`team-chat-apps` paths in Zoom Rivet docs and samples**

`team-chat-apps` is an older Team Chat documentation path that some Zoom Rivet docs and samples still reference. The Rivet SDK skill in the partner-built Zoom plugin for Claude records this among its contradiction and drift notes, and adds that current docs may use updated routing. The skill states the routing change as a possibility and does not claim that every doc or sample is affected.